Earlier in 2026, a sales operations analyst named Hyun-woo kept hitting the same wall. He would ask Claude something in his team's Slack channel, the answer depended on a tool only he could log into, and the channel had very few tools hooked up.

That was how Claude Tag (beta), Anthropic's product for adding Claude to a Slack channel, worked before personal connectors launched on September 24, 2026. Claude could only use the connectors, meaning links to outside tools, that an admin had attached to the channel. According to Anthropic, most organizations keep that list short on purpose: "they want access to follow the person, not the channel." With the launch, which began on Team plans with Enterprise to follow, Claude can use Hyun-woo's own connectors for a request he makes in a channel.